**A child organization seems absent from our parent-level cost report, and the response shows no warning. What could exclude it?**

Two rules in the Usage and Cost Analytics API (beta) can drop an organization from a report made with a parent organization's key. First, child organizations with HIPAA readiness enabled are left out, and nothing in the response tells you so. Second, the report covers the organizations that are children at the time of the request. An organization that has left contributes no usage at all, even for dates when it was still linked.

The membership rule works in reverse for newcomers: once an organization is a child, the report includes its usage from before it joined.